**`marketplace_validate_deadline_exceeded`**

`marketplace_validate_deadline_exceeded` is a report code from plugin marketplace validation in the Claude Enterprise Plugins API. It appears as `manifest_error_code: "marketplace_validate_deadline_exceeded"` when a validation did not finish within 120 seconds. That duration is the longest a call to `validate_repository` or `validate_archive` can spend validating, so configure your client's timeout to be well above 120 seconds.